Piotr's team runs agents through more than one API provider and saves sessions in its own store. While debugging an old conversation, he wants to know which provider it went through. He also notices an unfamiliar kind of entry in newer transcripts, including those of branched sessions.

That entry answers his question. Release 0.3.337 of the Claude Agent SDK for TypeScript added `api-request-route` entries to transcripts and session stores. They name the API provider that a conversation may have used, so Piotr should read them as a possibility rather than as proof of the route taken.

`forkSession` copies these entries, which explains why they appear in his branched sessions too. His transcript parser and session store should expect `api-request-route` entries from version 0.3.337 onward.